When modernized code behaves differently from the legacy code and the notes describe that difference as intended, only a person may record the approval; Claude is told never to do it. The person has three options. To approve one case, they add `approvedDifference` to it. They can also use the table in `BASELINE.md`. To cover a whole input at once, they place an entry at the top of `fresh-cases.json` pairing the input's id with a reason, such as `"approvedInputs": {"F23": "why"}`. The rule is part of `modernize-verify`, a command of the Code Modernization plugin for Claude Code.